**Q: When a supervisor builds a practice-area guide for the legal-clinic plugin, do they have to write the intake questions from a blank page?**

Usually not. In the intake step of `/legal-clinic:build-guide`, a skill in the legal-clinic plugin of Anthropic's anthropics/claude-for-legal repository, Claude is told to show the supervising attorney the generic intake defaults for the practice area first. These are the same defaults the plugin's `client-intake` skill uses. The supervisor reacts to that list, and Claude captures questions to add, questions to remove, questions to rephrase, a list of red flags students should look for, and good-fit criteria, meaning what makes a case one the clinic takes versus one it refers out. The defaults cover Immigration, Housing, Family and Consumer.